**I assumed a Claude Managed Agents session was fire-and-forget: start it, wait, read the output. Can I actually step in while it's working?**

You can, through the session event stream. It is how you send events to a session, stream its responses, and interrupt or redirect it while it is still running.

Tool approvals are one example of this two-way traffic. When a tool call needs approval, the session emits an `agent.tool_use`, `agent.mcp_tool_use` or `agent.custom_tool_use` event with `evaluated_permission` set to `"ask"`, and you reply by sending a `user.tool_confirmation` event. In the Python SDK, events go out through `client.beta.sessions.events.send`. Claude Managed Agents is in beta and uses the `managed-agents-2026-04-01` beta header.